Claude working across Excel and PowerPoint is a capability that Anthropic announced with its Cowork updates for finance. Claude moves between the two apps and carries context with it, so that retrieving data, updating models and building deliverables form a single continuous task. According to Anthropic, an end-to-end finance workflow can therefore happen in one session without switching tools, running from research across market data providers through updating a model to building the deck.